A developer building a checkout-bug hunter on `claude-fable-5-1` wraps console logs and network traces in custom objects, unsure what the SDK expects back. She also worries about pages whose console has logged nothing.

For the browser toolset class in the Python and TypeScript SDKs (beta), the answer is a plain string. Six driver members, the browser actions in her subclass of `BetaAbstractBrowserToolset20260801`, work this way:

- `read_page`
- `get_page_text`
- `find`
- `read_console`
- `read_network`
- `javascript_exec`

Claude reads the returned string itself, so she can drop the wrapper objects and format the logs as text. A quiet console needs no special handling either. When a member in this group returns an empty string, Claude reads `(empty)` in its place.